Any of Spotify's internal tools can now be used by the company's coding agent, because users are able to add tools themselves. That replaced an earlier arrangement, in force prior to V2, where the agent was limited to a fixed allowlist of tools that Spotify trusted. Niklas Gustavsson of Spotify described the change to Boris Cherny on Office Hours, along with the underlying design: a Kubernetes pod running the Claude Agent SDK and given tool access. The agent built this way is Honk.